**Permitted fallback models and the token**

Permitted fallback models are the models on which a given Claude refusal's token may be redeemed under the fallback credit beta (`fallback-credit-2026-07-01`). A retry that names a model outside that set is rejected with a 400 `invalid_request_error`, where `{model}` stands for the retry's model:

```text
fallback_credit_token: is not valid for model `{model}`
```

There are two fixes: switch to a permitted fallback model, or drop the token.